**Q: So the closing assessment in a `k12-lesson-plan-creation` social studies lesson is finished in class, not sent home as an essay?**

Right. In this Anthropic skill, the exit ticket is sized to the minutes remaining in the period and is never a take-home essay. Students answer the lesson's supporting question with a claim plus one or two pieces of cited evidence, scaled to the grade band, and the plan gives 2–3 success-criteria bullets. After it comes the final part, "If you adapt this lesson". That names the 2–3 parts the lesson depends on, each as a noun phrase with a one-sentence reason grounded in the standard. The lesson's central organizer or source-work structure must be among them.